Anthropic's slow-command reminder targets Claude Opus 5.6 agents that spend a long time on tests, builds, and scripts. Its text begins:

```text
One of your commands was slow. From now on, make slow commands finish sooner.
```

Three delivery rules apply. The application sends it as a system message whenever a command takes longer than 15 seconds. It sends it no more than once per minute. It leaves each reminder in the conversation history after sending it.